**Q: What knobs control which paths the file tools can touch on a self-hosted Claude Managed Agents worker? I need the names for all the SDKs.**

There are two, both options of `AgentToolContext`, the context in which tool calls run:

| Purpose | Python | TypeScript | Go |
| --- | --- | --- | --- |
| Extra reachable directories | `allowed_roots` | `allowedRoots` | `AllowedRoots` |
| Directories closed to changes | `read_only_roots` | `readOnlyRoots` | `ReadOnlyRoots` |

The first widens the reach of `read`, `write`, `edit`, `glob` and `grep` beyond the working directory. The second makes `write` and `edit` refuse any path under the directories that you list.

Both options govern the file tools only. The `bash` tool stays unconstrained, so the policy is a guardrail rather than a sandbox. Managed Agents is a beta feature that uses the `managed-agents-2026-04-01` header.